**The error says to contact the IT administrator, but that's me**

*My Claude Managed Agents script runs in a cloud sandbox and calls the Messages API with a key from our other Claude organization. It prints this, and I never wrote any such policy:*

```text
Access restricted by network policy. Contact IT Administrator.
```

That message is the Claude API's 403 response when a Messages API call leaves a Managed Agents (beta) cloud sandbox with `limited` networking and carries a key from another Claude organization, such as your company's second one. A valid key doesn't prevent it, and neither does having `api.anthropic.com` as an allowed host. Move the call out of the sandbox. Don't replace the key with an API key or access token from the organization that runs the session.